**Checking chat, client version and CRC port data on the Zoom dashboard**

Chat metrics on the Zoom dashboard are fetched with Get chat metrics, whose granular OAuth scope is `dashboard:read:chat`. An app that wants the client versions calls List the client versions under `dashboard:read:client_versions`. Port usage for the Conference Room Connector (CRC) comes from Get CRC port usage under `dashboard:read:crc_port_usage`. A full scope adds `:admin` or `:master`, as in `dashboard:read:chat:master`. The file that records these pairings is `granular-scopes.md` in the partner-built Zoom plugin, part of Anthropic's knowledge-work-plugins repository.